Validate Plugin Marketplace Archive, part of the Claude Plugins API for Claude Enterprise organizations (excluding those with HIPAA readiness enabled), allows 10 requests per minute per organization. That allowance is shared with the other validation endpoint, Validate Plugin Marketplace Repository. Every validation request also counts toward a second limit: the 300 requests per minute that Plugins API `GET` requests share.